**Q: Our build image is still on Python 3.9. Will it run version 1.0 of Anthropic's Python SDK? Also, why is something called `httpx2` showing up in the dependencies?**

Python 3.9 is too old. Version 1.0 of the Python SDK for the Claude API, released on August 20, 2026, required Python 3.10 or later, so the image needs a newer interpreter before you upgrade.

The `httpx2` package is expected. In v1.0 the SDK's HTTP layer, the part that sends requests over the network, moved from `httpx` to `httpx2`, a maintained fork that is API-compatible with `httpx`. The switch matters if your own code builds HTTP objects for the SDK: a custom `http_client`, `Timeout`, or transport object had to come from `httpx2` as of that release.